Any year in which assets fail to match the sum of liabilities and equity gets flagged in red when Claude builds a balance sheet for an equity research model. The test applies to every year separately, actual and projected. Red fits the model's color coding, which reserves red text for errors or flags that should be resolved. This test is the Balance Check row, placed at the bottom of the Step 6 balance sheet in Task 2 of the initiating-coverage skill, published in the equity-research plugin of Anthropic's anthropics/financial-services repository.